**Q: My understanding is that an endpoint, in the FDA template bundled with Anthropic's clinical-trial-protocol skill, is a measurement of what the intervention does. Have I got that right?**

Yes. `FDA-Clinical-Protocol-Template.md` in the anthropics/healthcare repository defines a study endpoint as "a specific measurement or observation to assess the effect of the study variable (study intervention)." The study intervention is the drug, biologic or device under study. The template attaches two expectations to that definition in Section 3, Objectives and Endpoints: endpoints should be prioritized, and they should correspond to the study objectives and to the hypotheses being tested.